"Empathy and competence" is the principle for customer success writing in Tribe AI's Brand Voice plugin for Claude Cowork, where energy is marked as warm and both formality and technical depth are medium. "Brevity and personality" governs social media, which is energetic (high), low in depth and low-medium in formality. "Authentic, less polished" covers internal comms, with medium energy, low formality and varying depth. The plugin's guideline template lists all three in its Tone-by-Context Matrix.